**Q: I like to know exactly what a plugin exposes before I add it. Which tools does grtwo-docs give Claude?**

The grtwo-docs plugin, which publishes and manages shareable documents from Claude, provides five tools:

- `publish_document`
- `get_document`
- `list_documents`
- `update_document`
- `delete_document`

Those names line up with the capabilities in the plugin's Claude marketplace listing. Publishing takes Markdown or HTML, creates a public or restricted grtwo-docs link, and returns a shareable URL. Retrieval fetches a document's content by its slug, the identifier for that document. Listing shows your documents, updating changes titles and body text, and deletion removes documents you no longer need.